**Q: Our internal tools rot because no engineer has time for them. How did Tennr deal with that using Claude?**

Tennr is a patient orchestration platform that helps providers get patients into the right care setting faster by automating intake, documentation, authorization, and scheduling work. In July 2026 it launched recruiting.tennr.com, an internal offer presentation portal built in Claude Code. It made Claude Tag, which brings Claude into Slack as a teammate, the portal's primary maintainer through a dedicated Slack channel. As Anthropic's September 2026 article described it, recruiters, People team members, hiring managers, and RevOps @-mention Claude with plain-language requests. Claude ships the code change, deploys it, and reports back, without pulling engineers off product work.